**My Zoom Video SDK UI Toolkit session won't join. Am I right that the JWT should be minted on the server and be short-lived?**

That matches the guidance. For a session that doesn't join, the UI Toolkit troubleshooting page of the Zoom plugin, a partner-built Claude plugin in the anthropics/knowledge-work-plugins repository, advises generating the JWT (the token supplied as `videoSDKJWT`) server-side and keeping its TTL, or time to live, short.

It adds two more steps. Check for clock skew, meaning a system clock that is out of step with the correct time. Also log the join errors that the toolkit surfaces through its callbacks, so you can see what the failed join reported. An expired JWT is among the common causes that the same page lists.